**The session runs on my laptop, so surely I can still continue it from my phone with Remote Control, even under our Claude Enterprise HIPAA configuration?**

That assumption doesn't hold. Claude Code Remote Control, which continues a local session from a phone or browser, is not available while the HIPAA configuration is applied to a Claude Enterprise organization, and no setting turns it on. Three related features are off in the same way. One is computer access, which lets sessions and scheduled tasks running in the cloud use a linked computer's files, apps, and browser. Another is Dispatch, the Cowork agent that runs tasks in the background. The third is session sharing links. Since members can't use these features, the question of Business Associate Agreement (BAA) coverage doesn't arise for them.